**Q: A colleague told me the Miggo extension for Claude is basically a single vulnerability lookup. Is that all it has?**

No, it is described as much broader than that. According to Miggo's listing in the Claude marketplace, the extension provides 25 tools for exploring and analyzing your organization's application security posture. Vulnerabilities are only one of the areas that those tools cover; the listing also names services, endpoints, findings, dependencies and third-party integrations. The extension is an MCP server for Miggo's public API, and it connects Claude to your Miggo security environment. The figure of 25 comes from the listing's description, while the tool list on the same page shows 24 names.